**Q: I'm new to plugins, so bear with me. A coworker told me that even though Mermaid Chart appears in the Claude marketplace, Anthropic doesn't vouch for how its tools behave. Did she get that right?**

She did. The Claude marketplace listing for Mermaid Chart, a plugin for validating and rendering Mermaid diagrams, carries this warning: "Only use plugins from developers you trust." The listing then gives the reason. Anthropic does not control which tools developers make available, and it cannot verify that those tools will work as intended or that they won't change. For Mermaid Chart, that applies to listed tools such as `display_mermaid` and `save_diagram`. Whether to add the plugin therefore depends on whether you trust its developer.